Redirects raise a question when a tab is created: should the first report show the starting address or the final one? For the Claude API's browser use tool (`browser_toolset_20260801`), the answer is the starting address, such as `about:blank`. The redirect target belongs in subsequent results, which list each tab at its URL of the moment. The choice is visible to Claude, because the API copies the active entry of the `browser_state` block's `tabs` into `Created new tab with tab_id: {tab_id}, URL: {url}. It is now the current tab.`, the success text for `new_tab`.